**To undo a custom cap in Claude Enterprise, should I look up the group's number and copy it onto the user?**

Copying the number only writes another per-user override. Delete the override instead, and the member falls back to any inherited seat-tier, group, or organization default. The Spend Limits API endpoint is `DELETE /v1/organizations/spend_limits/{spend_limit_id}`, and it takes the spend limit's `spl_` ID, not the user ID. In the Python SDK:

```python
import anthropic

client = anthropic.Anthropic()

deleted = client.beta.organization.spend_limits.delete("spl_01RsTuVwXyZaBcDeFgHiJk")
print(deleted.id)
```

The response includes the `id` of the removed limit. You need an Enterprise Admin API key with the `write:spend_limits` scope, and the ID must belong to a per-user override, because seat-tier, group, and organization-level rows can't be deleted here.